A clinic director reviewing a student's printed schedule sees a capitalized line at the top. The student asks whether it can move to a footer, and why the data file beside it lacks the line.

The study-plan skill in the Law Student plugin of Anthropic's claude-for-legal repository requires this header, taken verbatim from the `## Outputs` section of the plugin config:

```
STUDY NOTES — NOT LEGAL ADVICE
```

It must be the first line of every in-chat plan summary and of any human-readable companion document saved next to the plan, such as `study-plan.md`. A footer is not allowed: the skill says not to omit, rephrase or relocate the header, calling it the output's identity rather than a disclaimer afterthought. The header stays out of `study-plan.yaml` because that YAML file is a data file.